# Exam question with model answer: taking a running install offline

**Question.** A team runs self-hosted Claude Managed Agents on Kubernetes with `egress.mode: publicInternet`. Its agents' commands need no network. Yesterday's finished sessions left reports in `/workspace`. Describe the move to `closed` mode and state what the move does not achieve.

**Model answer.**

*Protect the files (3 marks).* On an existing install, the change permanently deletes every session's `/workspace` files, including those of finished sessions. Yesterday's reports must be copied out, after running sessions have been allowed to finish.

*Prepare the values (3 marks).* Sandboxes in `closed` mode have no DNS, so they need the server's IP address, printed by `kubectl -n cma-server get svc cma-server -o jsonpath='{.spec.clusterIP}'`. Swap the whole `egress` block of `cma-values.yaml` for this one, using that address:

```yaml
egress:
  mode: closed
  closed:
    hosts:
      - name: cma-server.cma-server.svc
        address: 10.96.0.20   # your server's address
  cmaServer:
    pods:
      namespace: cma-server
      matchLabels:
        anthropic.com/role: server
    port: 8400
```

`cmaServer` still selects the server pods. If the server values file has `earlierNames: true`, use the Service name `cma-onprem` in the command and in `name`.

*Apply in order (2 marks).* Carry out "Remove the sandboxes of earlier sessions", a step of the egress gateway installation, and then upgrade:

```bash
helm upgrade cma kubernetes/chart --namespace cma -f cma-values.yaml --wait
```

*State the limits (2 marks).* `closed` blocks internet access from sandboxes without stopping every exit. Sandbox code that carries its own key or token for the team's server can store data on that server. The mode's remaining limits, described in the documentation in the release archive, should be reviewed before agents take on real work.

**Common lost marks:** assuming that finished sessions keep their files, or upgrading before copying.